A DevOps engineer switches between two ways of using Claude Code in VS Code: the extension's chat panel, and the command-line tool running in the integrated terminal. He has turned off automatic sharing of his selection and open file, and wonders whether the terminal needs its own configuration.

It doesn't for those two settings. `claudeCode.attachSelection` (selected text, Claude Code v2.1.300 or later) and `claudeCode.attachOpenFile` (the open file's path) are VS Code settings that also apply when the Claude Code CLI runs in VS Code's integrated terminal.

The two are not identical in every respect, though. The chat panel withholds text selected in some excluded or ignored files, and only the chat panel does this. If he turns Attach Selection back on, he should not count on the CLI in the terminal to hold back such text.